**Q: I spotted "CrowdStrike Falcon Foundry" in the Claude plugin marketplace. What is it for?**

CrowdStrike Falcon Foundry is a plugin, listed in the marketplace on claude.com, that gives Claude development skills for building cybersecurity applications on CrowdStrike's Falcon platform. Its listing names seven areas: UI development, collections, functions, workflows, API integration, security patterns and debugging workflows. The range runs from the parts of an app that a user sees, such as UI pages, to the parts that run behind them, such as serverless functions and integrations with other APIs. It also covers securing the app and troubleshooting it when something breaks.